A developer at a property management firm has working Python code that asks Claude about one lease. She now wants to submit many such jobs together, each with its own label.

The Message Batches API fits, and the Python SDK creates a batch with `client.messages.batches.create(requests=[...])`. Every entry in `requests` has two keys. The `custom_id` is a label that she chooses, and `params` holds the familiar Messages API fields `model`, `max_tokens` and `messages`. Here `pdf_data` is a base64-encoded lease:

```python
import anthropic

client = anthropic.Anthropic()
message_batch = client.messages.batches.create(
    requests=[
        {
            "custom_id": "my-first-request",
            "params": {
                "model": "claude-opus-5-6",
                "max_tokens": 1024,
                "messages": [
                    {
                        "role": "user",
                        "content": [
                            {
                                "type": "document",
                                "source": {
                                    "type": "base64",
                                    "media_type": "application/pdf",
                                    "data": pdf_data,
                                },
                            },
                            {"type": "text", "text": "Summarize the renewal terms."},
                        ],
                    }
                ],
            },
        },
    ]
)
```

Each further lease becomes another entry in the list, with its own `custom_id`.